**Shortcuts and their consequences: clients of the self-hosted Files API**

The Files API is a preview feature of self-hosted Claude Managed Agents servers. Clients upload files as on the hosted service, plus one beta, and download the outputs that an agent writes in its sandbox. The table pairs common shortcuts with the reason to avoid them.

| Shortcut | Why it fails | What to do |
|---|---|---|
| Omitting the files beta on a list or download | Any request that uploads, lists, reads, downloads or uses a file without it gets `400` | Send `self-hosted-files-2026-12-09`; with cURL, in the `anthropic-beta` header |
| Expecting the `ant` CLI to behave like the SDK | SDK session calls add the Managed Agents beta automatically, but `ant` session commands need it passed | Use `--beta` for the files beta and add `--beta managed-agents-2026-04-01` |
| Downloading as soon as the session is idle | Outputs may not be stored yet | Wait for `session.files_synced` |
| Waiting with no deadline | The event isn't sent for a turn that changed no outputs | Stop after a limit such as 5 minutes |
| Downloading every listed file | The list includes the client's uploads, which can't be downloaded | Check `file.downloadable` |
| Saving under `file.filename` | Names can repeat | Save under `file.id` |

The `session.files_synced` event marks the point at which the server has finished copying one turn's outputs. It is in preview, subject to change, and needs the `self-hosted-files-2026-12-09` beta in the `anthropic-beta` header.

To watch for it, request the session's events restricted to the types `user.tool_result` and `session.files_synced`, with `order="desc"` and `limit=1`. Repeat the request until its single result is `session.files_synced` and no longer the last tool result.